Community Moderator, the Model Context Protocol (MCP) role for moderation and Code of Conduct enforcement, is a parallel track on the contributor ladder. SEP-2148 (MCP Contributor Ladder, created 2026-01-15, status Final) states that it is not a prerequisite for technical advancement. A moderator may simultaneously hold other roles, such as Member or Maintainer. Moderator experience is valued for advancement to any role, particularly where community judgment is important.